`DISABLE_AUTOUPDATER` set to `1` disables Claude Code's automatic background updates. It does not block updating altogether, because a manual `claude update` still works. A separate variable, `DISABLE_UPDATES`, blocks both the background updates and the manual command. Adding the `export` line to a shell profile such as `~/.bashrc` or `~/.zshrc` applies it to every session.

```bash
export DISABLE_AUTOUPDATER=1
claude
```